Leftovers in a customer-held Amazon S3 bucket for Enterprise Frontier Safeguards (EFS) are cleared on a schedule that no Terraform variable alters. Current inventory reports expire at 14 days. Incomplete multipart uploads anywhere in the bucket are aborted 7 days after initiation. Noncurrent versions last 3 days under `slab/`, `media/`, `inventory/`, `safeguards-data/slab/`, `safeguards-data/media/` and `safeguards-data/inventory/`. Expired delete markers are handled bucket-wide by setting `expired_object_delete_marker = true`, in the rule named `anthropic-expire-delete-markers`. These rules must stay as written for the bucket to pass "Test setup" and later checks.